The onboarding flow of an issue-triage tool returns a 409 whenever a user connects Linear a second time. The same team also wants to repoint an old credential at a different server address and finds that the field won't change.

Both follow from key rules in Claude Managed Agents vaults (beta). A vault is one end user's collection of credentials, and each credential has a key: `mcp_server_url` for MCP credentials, `secret_name` for environment variable credentials. A key must be unique among the vault's active credentials, so a second active credential for `https://mcp.linear.app/mcp` is refused with a 409.

Keys are also immutable. Changing `mcp_server_url` or `secret_name` means archiving the credential and creating a new one. A user who reconnects with a fresh token for the same server needs neither step, because secret values on the existing credential can be updated.